**First time opening an MCP tunnel's detail page in the Claude Console. What am I supposed to take from the Connection box?**

That section holds two fields. **Domain** is the value assigned to your tunnel, shaped like `abcd1234.tunnel.anthropic.com`. Copy it, because your proxy's routes are subdomains of it. **Token** is the secret that your tunnel stack dials in with. Click the eye icon (**Show token**) to fetch it, then use the copy icon and put it in the stack's secret store. Each reveal is recorded in your organization's Compliance API activity log. With programmatic access, the stack fetches the token through the Tunnels API, so copying it by hand belongs to the manual flow. MCP tunnels on Claude Platform are in research preview.